`actor` is the object in an Inference hooks prompt frame (Claude Enterprise only) that names the principal a request is attributed to. It is discriminated on `type`, with the value `"user"`. Its `id`, `email_address`, and `groups` can each be null. The `id` is a tagged identifier that stays stable across requests for the same account.

```json
"actor": {
  "type": "user",
  "id": "user_01AbCdEfGhIjKlMnOpQrStUv",
  "email_address": "alice@example.com",
  "groups": [{ "name": "Finance" }]
}
```